**Checking inputs before an MCP tool runs**

An empty title, an absent workspace ID or a due date that is not written as YYYY-MM-DD should be caught by a Claude Code plugin command before any Model Context Protocol (MCP) tool is invoked. If one of these example checks fails, the command goes back to the user and requests the missing data. Only when the inputs are valid does it call the tool, and it still deals gracefully with any error that the tool returns. Anthropic's plugin-dev toolkit recommends this sequence under the heading "Parameter Validation" in the mcp-integration skill's tool-usage guide.